**Q: We just signed for Claude Enterprise. That means Zero Data Retention is already on for Claude Code, correct?**

Not automatically. Enterprise is the only Claude subscription plan on which Zero Data Retention is available for Claude Code, but the standard Enterprise plan doesn't include it. Anthropic has to enable it separately, and it does so for qualified accounts. Until that separate enablement has happened, don't assume your organization has it.

Pro, Max, Ultra, and Team don't offer Zero Data Retention at all. That comparison covers claude.ai sign-ins only, and other ways of authenticating have their own terms. The Anthropic Console and Claude Platform on AWS offer it to qualified accounts, and Google Cloud (Anthropic managed) offers it on request. On Amazon Bedrock, Google Cloud (Google managed), and Microsoft Foundry it is subject to your agreement with the cloud provider.